**Q: What packages for the Deepgram + Claude Cookbook notebook?**

The Claude Cookbook's Deepgram notebook, published April 10, 2024, transcribes audio with Deepgram and then asks Claude for interview questions. It installs its Python dependencies in the first step with four commands:

```python
%pip install requests ffmpeg-python
%pip install deepgram-sdk --upgrade
%pip install requests
%pip install anthropic
```

That gives you `requests`, `ffmpeg-python`, `deepgram-sdk` and `anthropic`. The notebook uses `requests` to download the audio file, `deepgram-sdk` to transcribe it, and `anthropic` to send the transcript to Claude. Only the `deepgram-sdk` line carries the `--upgrade` flag, and `requests` appears in two of the commands. Run the cell with the play button on its left, or click the cell and press Shift+Enter (Shift+Return on a Mac).